Nobody can name in advance every shell command that should be refused, and any command left off a blocklist gets run. For the Claude API bash tool, through which Claude asks your application to execute commands, the better design names what is permitted and refuses the rest. Anthropic's Python example tests the first token against `ls`, `cat`, `echo`, `pwd`, `grep`, `find`, `wc`, `head` and `tail`:

```python
executable = tokens[0]
if executable not in ALLOWED_COMMANDS:
    return False, f"Command '{executable}' is not in the allowlist"
```

This approach is an allowlist. It works as a tripwire only, so container or virtual machine isolation remains necessary.